**Checklist for getting tool spans out of our own sandbox?**

*Managed Agents, self-hosted sandbox, TypeScript worker. Keep it practical.*

In a self-hosted sandbox, your infrastructure runs the agent's tools, and the Anthropic SDK's environment worker is the component that traces them with OpenTelemetry. This holds for the worker in the Python, TypeScript, and Go SDKs, so yours qualifies. Two things are needed:

1. Set up SDK tracing in the process that runs the worker.
2. Allow network traffic from the sandbox to your observability platform or OpenTelemetry Collector.

The worker then emits a span for each tool it runs and each request it sends, grouped under one `anthropic.environment.work` span per work item. When the worker sends a tool result, the API span for that request nests under the matching SDK span.